High, medium, low and info are the only ratings a finding can carry when a subagent (one of several parallel agents) reports in the Python orchestration mode example that Anthropic built on the Claude API with `claude-opus-5-6`. A label such as "critical" is outside the schema, because `"enum": ["high", "medium", "low", "info"]` restricts the string field `severity`. The rated findings form an array of objects, and they travel with a short synthesis of two or three sentences. Neither part is optional in the `report_findings` input schema:

```python
"required": ["summary", "findings"],
```